Every test in Kwame's date-parsing module passes, yet users keep reporting failures with inputs he never thought to try, such as empty strings and the last day of a month. His tests cover the cases he imagined while writing the code. To improve coverage, he can ask Claude Code to identify edge cases he might have missed. Claude can analyze the code paths and suggest tests for three often overlooked areas: error conditions, boundary values and unexpected inputs. Kwame might write "identify edge cases I might have missed in the date parser", review what Claude Code suggests, and then follow with "add test cases for edge conditions in the date parser" to have the tests written.